The Amazon Selling Partner plugin, a beta plugin that links Amazon Seller Central to Claude, lets sellers ask Claude about sales, inventory and listing performance, according to its page on the Claude marketplace. The page says the recommendations are "grounded in your own data, not generic advice." It also says that the seller reviews and approves every action and does so without switching back to Seller Central.